People who want to ask Claude how the nation is doing can link it to a collection of government data rather than leave it without such a source. The organization that arranges and maintains this data is USAFacts. The link between that data and Claude is offered in the Claude marketplace under the name USAFacts Government Data Connector, where an "Add to Claude" button appears on its page.